**Capturing what Claude wrote back**

A training coordinator studies how staff use Claude in Word and has been collecting screenshots of answers, because her team's telemetry shows questions only.

If the organization's Claude for M365 OpenTelemetry collector is delivered by an administrator-managed settings document, such as the one Claude for Government delivers, the administrator can select the content category for Claude's responses. The reply is then recorded as `response` on each model call's span (spans are sent only while traces are on). Each completed model call whose reply contains text also produces a log record, `office_agent.assistant_response`, carrying:

* `event.name`
* the reply as `response` and `response_chars`
* `model` and `request_id`
* the same surface, session, member, and organization attributes as its model call

Collectors set up the standard way, without such a settings document, do not include assistant response text.